**Shortest advisor list?**

*Writing a config validator. Allowed advisors for `claude-mythos-5-2`?*

Two: `claude-mythos-5-2` and `claude-fable-5-2`. The same pair is the complete list for a `claude-fable-5-2` executor. In the Claude API advisor tool (beta), the executor is the request's top-level `model` and the advisor is the `model` in the tool definition, and the advisor has to be at least as capable as the executor.

Have the validator reject every other ID, because the API returns a 400 for each one. That includes the previous versions, `claude-fable-5-1` and `claude-mythos-5-1`. Add one more check while you're there: Claude Mythos 5.2 and Claude Fable 5.2 executors reject forced `tool_choice`, so a config that forces the advisor call is invalid for them. The prompt has to encourage the call instead.